**`AZURE_TENANT_ID`, `AZURE_CLIENT_ID`, and `AZURE_CLIENT_SECRET`**

`AZURE_TENANT_ID`, `AZURE_CLIENT_ID`, and `AZURE_CLIENT_SECRET` describe a service principal that a self-hosted Claude Managed Agents server uses to reach Microsoft Foundry through Microsoft Entra ID. Entra ID applies when `ANTHROPIC_FOUNDRY_API_KEY` is left unset. The server can also obtain its token for a managed identity or for a workload identity on Azure Kubernetes Service. Whichever identity is used must have an Azure role on the Foundry resource that permits calls to its model deployments.